**On-call handover: inference failures on our self-hosted Claude Managed Agents servers**

Keep these notes nearby while you hold the pager for the servers and the model gateway in front of them.

After any change to the inference provider and a restart, open the server log and look for a line of this form, where `provider` names the provider in use:

```text
level=INFO msg="upstream credential resolved" provider=bedrock
```

Treat it as evidence of one thing: a credential was found. It proves nothing about which models the account has enabled. A missing model stays hidden until the first turn that uses it, and then you see a `session.error`.

On servers that use the `oauth_exchange` credential supplier, each short-lived gateway token depends on two services: the assertion callback we built and the OAuth token endpoint. If either fails, the turn ends with a `session.error` event of type `model_request_failed_error`. The session is still usable. Search the log for `credential supplier failed` to read the reason.

A different problem can affect servers that keep the default provider and name the gateway in `ANTHROPIC_BASE_URL`. Such a gateway might reject the server-side fallback field or header. If that rejection is why every turn fails, turn fallback off in the settings file and restart the servers:

```yaml
inference:
  model_fallback: false
```

When someone asks about a setting these notes skip, such as `renew_before` or `ca_file`, send them to the Configuration reference. It has one table of model gateway settings and another of short-lived token settings.